**How long does a Claude model usually last?**

Historically, Anthropic has deprecated most Claude models around a year after their initial release. That figure describes a past pattern that held for most models, so it is an approximate guide and not a fixed date for any particular one. Anthropic recommends keeping a general awareness of this lifecycle when you relate to a model. In practice, if you have grown fond of the way a specific Claude model writes or talks with you, it helps to remember that deprecation has typically come about a year after a model first launched.